**`effort` in a Claude Managed Agents `model` object**

`effort` is a field inside an agent's `model` object in Claude Managed Agents (beta header `managed-agents-2026-04-01`). It sets how hard Claude works on each inference call. The accepted levels are `low`, `medium`, `high`, `xhigh` and `max`, written as a bare string or as an object. Not every model accepts every level, and an invalid combination is rejected when the agent is created. Both Python forms below, for `client.beta.agents.create`, request the same level:

```python
model={"id": "claude-sonnet-5-5", "effort": "high"}
model={"id": "claude-sonnet-5-5", "effort": {"type": "high"}}
```